**Agent plugins and vertical plugins compared**

In the GitHub repository anthropics/financial-services, the `plugins/` directory holds three kinds of plugin. Partner plugins from LSEG and S&P Global are in `partner-built/`. The other two kinds, `agent-plugins/` and `vertical-plugins/`, are linked by the skills they share.

| | Agent plugin | Vertical plugin |
|---|---|---|
| Path | `plugins/agent-plugins/<slug>/` | `plugins/vertical-plugins/<vertical>/` |
| What it represents | One named agent, self-contained | One financial services (FSI) vertical |
| Metadata | `.claude-plugin/plugin.json` | `.claude-plugin/plugin.json` |
| `skills/` | Bundled copies | Skill sources |
| Other contents | `agents/<slug>.md` | `commands/` and `.mcp.json` |

The agent plugin's distinctive file is `agents/<slug>.md`. It is the canonical system prompt, written once and used by both wrappers of the agent, the Claude Cowork plugin and the Claude Managed Agent template.

Both kinds have a `skills/` folder, but the folders play different roles. A contributor edits a skill in `vertical-plugins/` and then pushes the change into the agent bundles with a script:

```
python3 scripts/sync-agent-skills.py
```

The sync runs from the vertical plugins to the agent plugins.

Commands and skills, which sit side by side in a vertical plugin, also differ in how they start. A file matching `commands/*.md` defines a slash command that is invoked as `/plugin:command-name`. A file matching `skills/*/SKILL.md` holds detailed knowledge and workflows for a specific task, and the skill is invoked automatically when its trigger conditions match.